**We just relaunched our site and a visitor emailed to say some links go nowhere. I'm new to this and noticed something called broken-link-checker inside a Claude plugin. When is it supposed to be used?**

Your situation matches its description on two counts. `broken-link-checker` is one of the two components of the Broken Link Checker plugin in the Claude marketplace, and it is meant to be used before checking a website or a page for broken links, dead links, 404 errors or missing images. The examples given for it are after a move or a relaunch, or when a visitor or a search tool reported dead links. Note the order: the component is intended for use before the check takes place.